A full lockdown of Claude's access is more than Claude Tag read-only mode provides. The mode, part of the beta Claude Tag API for Claude Enterprise organizations, refuses a person's attempt to attach or detach a Claude Tag Bundle, which gives Claude access to things such as repositories. Some other Bundle changes are allowed, including editing what a Bundle holds. As a result, people can still widen what Claude can reach while the mode is on.